**Setup passed on Helm, but the MCP tunnel fix has two steps left**

A passing setup run doesn't finish a domain or ID correction for a Claude Enterprise MCP tunnel on Helm with a setup-issued server certificate. The upgrade may leave the existing pods in place, so they need an explicit restart. First let any rollout end, and confirm that `kubectl -n mcp-tunnel get pods -l app.kubernetes.io/component=gateway` shows no pod as `Terminating`. Only then run `kubectl -n mcp-tunnel rollout restart deployment/mcp-tunnel`. Substitute your install name if it differs from `mcp-tunnel`.